A film festival's program-notes agent covers six directors per brochure. Its prompt says "use the helper when useful", and the developer wants clearer wording on whom to call, for what, and how many at once.

In a Claude Managed Agents multiagent session (beta), the lead gets delegation tools automatically and decides when to use them, guided by its `system` prompt. The research pattern refers to the worker by its agent `name`, "Web researcher", and spells out the rule:

```python
system="Plan the work. Delegate each independent, reading-heavy question to Web researcher, one self-contained task per spawn, several in parallel."
```

A spawn starts a thread with a fresh context window, which is why each task must be self-contained. Threads run in parallel in the same container. In the Python SDK, create the worker with `name="Web researcher"` through `client.beta.agents.create` and add `worker.id` to the lead's `subagents.predefined_agents` list.